Many developers keep an API key in their shell startup file for everyday Claude work. That habit matters on the day they export an `org:admin` OAuth token to administer their organization: the Anthropic SDK and the `ant` CLI keep authenticating with the key, so Admin API endpoints that reject keys, such as federation rules, still refuse the call. The cause is precedence. `ANTHROPIC_API_KEY` outranks `ANTHROPIC_AUTH_TOKEN` whenever the two are set together, so the key variable has to be removed from any shell meant to use the token.